"Did someone delete our deploy identity?" an on-call engineer for an elevator-maintenance dispatch tool writes in chat, after `terraform apply` stops with an error at a service account. A colleague suggests dropping the entry from Terraform's records.

Deletion isn't what the error shows. With the beta Anthropic Terraform provider (`anthropics/anthropic`) on the Claude API, a login or federation profile without the `org:admin` scope can't see service account or federation resources. A plan, apply or destroy that reaches them stops with an error and keeps them in state, Terraform's record of what it manages. The resources may well still exist.

For that reason the colleague's suggestion, `terraform state rm`, must not be used to clear the error. The engineer should give the provider block that manages those resources a credential with `org:admin` and plan again.